**`read_only` access for Managed Agents memory stores**

`read_only` is the `access` value that stops a Claude Managed Agents session from writing to an attached memory store, a beta collection of text documents that persists across sessions. It limits prompt injection risk, where untrusted input leads the agent to save malicious content that later sessions trust. Choose it for reference material, shared lookups, and any store the agent has no need to modify. A Python `resources` entry:

```python
{
    "type": "memory_store",
    "memory_store_id": store.id,
    "access": "read_only",
}
```